# Troubleshooting: HTTP 400 from `GET /v1/files/{file_id}` on the Claude API

**Symptom.** A call to Get File Metadata, the Files API endpoint of the Claude API that retrieves the metadata of a single File, comes back with HTTP status 400 instead of the File's details.

**Why the status is not enough.** Four specific error codes are listed for `GET /v1/files/{file_id}`, and all four share status 400. Logging the status alone cannot tell you which of them occurred.

**Where to look.** Parse the JSON response body and follow the path `error.details.error_code`: the `error` object, then `details` inside it, then `error_code`. The specific code is the value at that location.

**Codes to compare against.**

| Value of `error.details.error_code` | HTTP status |
|---|---|
| `claude_code_key_creator_not_member` | 400 |
| `cmek_key_disabled` | 400 |
| `cmek_key_network_blocked` | 400 |
| `organization_on_hold` | 400 |

Two of these values begin with the same prefix, `cmek_key_`. Compare the full string, because a prefix match would treat `cmek_key_disabled` and `cmek_key_network_blocked` as one error.

**If nothing matches.** The table is not the complete set of possible failures. Every method of the Claude API can also return the general HTTP errors, and Get File Metadata is no exception. Error handling for this endpoint needs a fallback branch beside the four named codes, and recording both the status and the response body in that branch preserves the information needed to diagnose the failure.